Placing trusted work in one environment and untrusted work in another does not isolate them in self-hosted Claude Managed Agents. Any caller who holds a role may start sessions in either environment and so use the network and files available to its workers, and the server API key spans all environments too. The unit that corresponds to a single tenant and a single trust level is the deployment.